The admin sign-in, made with `ant auth login --profile admin --admin` and exported as `ANTHROPIC_AUTH_TOKEN`, serves storage setup for Enterprise Frontier Safeguards (EFS, beta) on Claude Models on Google Cloud (Google managed). Onboarding calls use a different credential. Ahead of its first end customer, a platform clears the token, leaves the `ant` CLI's admin profile, and then signs in with the CLI to its default workspace or picks another credential for onboarding calls.

```bash
unset ANTHROPIC_AUTH_TOKEN
```